**Our Claude Code self-hosted runner seems to be failing its polls. Where can I see the reason without digging through everything?**

Request `GET /healthz` on the runner's health port and read the `last_error` field in the JSON body. It tells you why the most recent poll failed. The field requires Claude Code v2.1.347 or later, and self-hosted environments themselves are in public beta on Team and Enterprise plans.

Be aware of who else can see it. Anyone able to reach the health port can read `last_error`, and the text can include host names as well as wording that came from a proxy or from the server.